The fund administration plugin is an add-on among Anthropic's financial services plugins for Claude. It reconciles the general ledger, traces breaks, prepares accruals and roll-forwards, writes variance commentary, and ties out NAV (net asset value). It builds on the financial analysis core plugin, which supplies shared tools and data connectors to the other plugins and should be added first.